The **Connectors** admin page at claude.ai/admin-settings/connectors is where an organization blocks a connector for everyone. A restriction set there carries over to Claude Tag, the Claude app that works in Slack channels: when Claude uses a member's own claude.ai connectors in a channel, a connector restricted for the organization stays restricted. Since no setting turns off personal connectors in channels entirely, restricting an individual connector on this page is the way to block that connector for every member.